**Claude Enterprise Administrator Guide**

The Claude Enterprise Administrator Guide is a resource published at https://claude.com/resources/tutorials/claude-enterprise-administrator-guide. It covers four subjects: SSO, SCIM, seat management and a rollout playbook. An administrator who is controlling MCP server access in Claude Code, for example with `managed-mcp.json` or with allowlists and denylists, can use the guide as related reading for these four wider administrative topics.